**Prerequisites for Keycloak with self-hosted Claude Managed Agents?**

*Short version, please: what do I need in hand before I open the admin console?*

Four things are needed before Keycloak can be set up to accept the workload authorization grants that a self-hosted Claude Managed Agents deployment signs:

- Keycloak must be at an `https` URL with no redirect.
- The clocks on Keycloak and on the deployment's servers must differ by less than 30 seconds.
- You need the deployment's issuer URL and its key set file.
- You need the MCP server's exact URL and its scope names.

Take the clock requirement seriously. When a call that should work gets an `answer` of `invalid_client` or `invalid_grant` in the session's deployment log, the clocks can be the cause.